**How should my error handler treat a customer-paid request that Anthropic can't collect on? I want users to keep working.**

With Linked billing (a beta feature of Claude Platform OAuth), the fallback is your decision. When Anthropic can't bill the linked customer, the Claude API refuses the request and never moves the charge to you. The usual triggers are a reached spend cap or organization spend limit, no credit on the customer's account that can pay, or an ended connection. To serve the user anyway, resend the request as one you pay for, by omitting `billing_policy` or by setting:

```json
"billing_policy": {"bill_to": "self"}
```

Including that field requires the beta header value `user-profiles-billing-2026-10-01`. The resend isn't open to organizations that Anthropic has limited to billing customers.